**Q: We use SCIM provisioning with Claude Enterprise. Do new hires get a seat automatically, and what happens if we've run out?**

On plans with the single Enterprise seat, a user provisioned through JIT or SCIM is assigned an Enterprise seat automatically at the time they're added. The condition is that your allocation has a seat available.

If there's no free seat, provisioning will not complete. It stays incomplete until an owner purchases an additional seat. An Owner or Primary Owner can do that under Organization settings > Organization and access by clicking "Manage" under **Total seats**. Before a wave of new hires, compare the headcount with your available seats so that provisioning isn't held up.